**Uppercase hosts, spaces and `:443` in mod links**

An `https:` address can still end up as plain text when a Claude Code mod draws it in the Desktop app or in the VS Code extension. Capital letters in the host, a space in the address, or an explicit `:443` port are each enough to cause it. All three differ from what JavaScript's `new URL(href).href` returns, and these two apps require the `href` prop of the mod's `Link` element to match that result (a missing slash after the host is the one exception). In the terminal, that requirement doesn't apply.

```javascript
// Drawn as plain text in Desktop and VS Code because of the space
Link({ href: 'https://example.com/my page', label: 'My page' })
```